The Goodnotes listing in the Claude marketplace describes a path from chat to page. Whether the material is text, flowcharts or images, the listing says users can move their ideas out of the conversation and onto the page. Once there, the content can be refined, annotated and shared in the Goodnotes app.